JetBrains expects the models built by LLM providers to keep getting more capable, CTO Vladislav Tankov told Anthropic in August 2026. What matters now, he said, is a kind of "cockpit" for software development, a space where agents and people collaborate and people manage the development process. JetBrains sees an opportunity to build next-generation products across the agentic software development lifecycle. Tankov forecast more and better shipped code for developers, a larger role in software creation for non-technical roles, and governance and clarity on return on investment for organisations.